**Q: I heard standalone Claude Design can only build a design system from a code repo. All we have is a nice PowerPoint and some screenshots. Are we out of luck?**

Those can work. Claude Design at claude.ai/design extracts a reusable design system (a beta feature on Pro, Max, Team, and Enterprise plans) from four kinds of assets:

- **Codebases:** link or upload a repository, such as a React component library, and Claude reads the components and styles.
- **Prototypes:** screenshots, web flows, and existing design files.
- **Slide decks or documents:** even a well-designed PowerPoint or PDF that reflects your brand, from which Claude extracts colors, layout patterns, and typographic choices.
- **Individual assets:** logos, color palette files, and typography specimens.

One of these is enough to begin.